Analysts at a travel-booking company want to read chatbot transcripts and review files, and a developer is about to grant them read access to the whole S3 bucket.

For an Enterprise Frontier Safeguards (EFS) bucket, the grant should be narrower. One KMS key encrypts these files and also the retained data, so the analysts get no S3 permission on other folders. Their own IAM policies carry everything, and the CloudFormation stack stays unchanged:

- `s3:GetObject` under `transcripts/`, `review-cases/`, `review-responses/`, `review-summaries/` and `review-notices/`
- `s3:ListBucket`, confined to those folders through an `s3:prefix` condition
- `kms:Decrypt` on the bucket's key

If they need a file's earlier versions, add `s3:GetObjectVersion` and `s3:ListBucketVersions`, limited to the same folders.